Repositories, plugins, credentials, and domains are the four parts of a Claude Tag Bundle worth comparing against what your scripts or Terraform configuration last set through the beta Claude Tag API, which only Claude Enterprise organizations can use. A mismatch can reveal a hand edit that widened Claude's access. Such a comparison finds some manual Bundle changes, not every one. It is needed because a number of Bundle changes stay allowed under Claude Tag read-only mode.